**Porting checklist: moving a Go batch job onto the beta service**

Anthropic's Message Batches API (`POST /v1/messages/batches`) processes Messages API requests asynchronously at 50% of standard prices. In the Claude Go SDK, ordinary batches run through `client.Messages.Batches`. Once a batch depends on a beta feature, it belongs on a second service, `client.Beta.Messages.Batches`. The following steps carry an existing job across.

1. **Change the service.** Calls that went to `client.Messages.Batches` now go to `client.Beta.Messages.Batches`.
2. **Rename the three creation types.** Each gains a `Beta` prefix: `MessageBatchNewParams` turns into `BetaMessageBatchNewParams`, `MessageBatchNewParamsRequest` into `BetaMessageBatchNewParamsRequest`, and `MessageBatchNewParamsRequestParams` into `BetaMessageBatchNewParamsRequestParams`.
3. **Name the betas.** `BetaMessageBatchNewParams` carries a `Betas` field of type `[]anthropic.AnthropicBeta`. List there each beta that the batch should turn on.
4. **Convert the conversation.** The swap reaches inside each request: the `Messages` field of `BetaMessageBatchNewParamsRequestParams` holds `BetaMessageParam` values where the standard struct held `MessageParam`.
5. **Update the polling loop.** Pass `BetaMessageBatchGetParams` where the code passed `MessageBatchGetParams`.
6. **Update the results reader.** `BetaMessageBatchResultsParams` replaces `MessageBatchResultsParams`, and the success case matches `BetaMessageBatchSucceededResult` in place of `MessageBatchSucceededResult`.

After steps 1 to 5, creation and one status check look like this, where `requests` is a `[]anthropic.BetaMessageBatchNewParamsRequest` and `betas` is a `[]anthropic.AnthropicBeta` built earlier:

```go
batch, err := client.Beta.Messages.Batches.New(ctx, anthropic.BetaMessageBatchNewParams{
    Betas:    betas,
    Requests: requests,
})
if err != nil {
    log.Fatal(err)
}
batch, err = client.Beta.Messages.Batches.Get(ctx, batch.ID, anthropic.BetaMessageBatchGetParams{})
if err != nil {
    log.Fatal(err)
}
```

The params struct after the batch ID is passed even when it is empty. Results arrive in any order, so match them to requests by `CustomID` and never by position.